**Onboarding note: which Claude models our unverified organization can call**

Welcome to the team. Our organization has not gone through any of Anthropic's verification programs, and that shapes which Claude API models belong in our code.

Eighteen Claude models are current. We can choose from 15 of them: three Fable, six Opus, four Sonnet and two Haiku. The remaining three are the Claude Mythos models, `claude-mythos-5-2`, `claude-mythos-5-1` and `claude-mythos-5`. Their status is Active, but for verified organizations only, so seeing "Active" beside a Mythos name does not mean we have access.

If a ticket mentions version 5.2, it points us to Claude Fable 5.2. Its alias (the ID string sent to the API) is `claude-fable-5-2`, and it is Active with a 1M-token context window and a 128K-token max output. Claude Mythos 5.2 has identical limits but carries the verification requirement.

Versions 5.1 and 5.2 exist in just two families among current models. The full set is `claude-fable-5-1`, `claude-fable-5-2`, `claude-mythos-5-1` and `claude-mythos-5-2`, all with 1M context and 128K output. No current Opus, Sonnet or Haiku model uses either number. With the two Mythos entries out of reach, our only 5.1 and 5.2 options are the Fable ones.

Being unverified costs us nothing in token limits. The 5-series has 13 current models: three each of Fable, Mythos, Opus and Sonnet, plus Claude Haiku 5.5. Every one is Active with the same 1M context window and 128K max output. Removing the three Mythos models leaves ten 5-series models that we can call at those limits.